**I assumed the YouTube Transcriber plugin for Claude sends the video off to some outside speech-to-text service. Is that how it works?**

Not according to the plugin's own description. YouTube Transcriber includes one skill, named youtube-transcriber, and that skill transcribes YouTube videos and playlists by extracting auto-generated captions directly from the browser. The transcript therefore comes from those auto-generated captions. The skill's description states the point in these words: "no API key, no external service, completely free." Those are the claims of the plugin's listing in the Claude marketplace, and they directly rule out an outside service as part of the process.